**Design note: one compaction feature across Google Cloud and Microsoft Foundry**

*Context.* Our chat service uses keep-tail compaction, the Claude Messages API technique that replaces old turns with a summary block while the newest turns follow it verbatim. We want to run the service on Google Cloud and on Microsoft Foundry with a single model setting.

*Status.* The feature is beta wherever it is offered: the Claude API, Amazon Bedrock, Amazon Bedrock (bedrock-runtime), Claude Platform on AWS, Claude Models on Google Cloud (Google managed), and Microsoft Foundry in both its hosted-on-Anthropic and hosted-on-Azure forms. Each platform has a list of supported models, and those lists are not all alike. The required beta header is `compact-2026-09-04`.

*Findings.* Claude Models on Google Cloud (Google managed) and Microsoft Foundry (hosted on Anthropic) match exactly. Both support Claude Fable 5.2, 5.1 and 5; Claude Mythos 5.2, 5.1 and 5; Claude Opus 5.6, 5.5, 5, 4.8, 4.7 and 4.6; Claude Sonnet 5.6, 5.5, 5 and 4.6; and Claude Haiku 5.5.

Microsoft Foundry (hosted on Azure) is narrower than any other platform. It supports seven models: Claude Opus 5.5, 5 and 4.8; Claude Sonnet 5.6, 5.5 and 5; and Claude Haiku 5.5. The Fable and Mythos families are absent.

*Decision.* All seven Azure-hosted models also appear on the other two targets, so the shared setting comes from that set. We chose Claude Sonnet 5.6. A later move to Claude Opus 5.6 or to a Fable or Mythos model would work on Google Cloud and on Anthropic-hosted Foundry, but the Azure-hosted deployment would need a separate model value.